Tomás is a product manager with a long launch plan that nobody on the leadership team will read. He wants something his colleagues can take in at a glance, and he also wants a rough picture of the new sign-up screen to show the engineers.

Claude Design fits both needs. It produces visuals, mockups, prototypes, and one-pagers meant for sharing with other people. Tomás can ask for one in the unified Claude experience, where chat and Claude Cowork share a single conversation.

He attaches the plan and writes "Make a one-page visual summary of this launch plan." Claude lays the plan out on a single page for him to review before he shares it. For the sign-up screen he asks for a mockup or a prototype. He can edit either result himself or tell Claude what to change, then share it by link or export it.